**Q: If it's unclear who is buying from whom, the commercial-legal plugin just applies whichever playbook we have and carries on, correct?**

That's not what it is instructed to do. The practice profile of the commercial-legal plugin (Anthropic's claude-for-legal GitHub repository), the team document every skill reads first, tells any skill that reviews or assesses a contract against the playbook to begin by determining which side the company is on. The side is usually obvious from whose paper it is: you are sales-side if the counterparty is buying your product and purchasing-side if you are buying theirs.

For unclear cases the instruction is short: "If it's not obvious, ask." The skill then reads the matching playbook. The profile also rules out mixing the two: "Never apply a sales-side position to a purchasing-side contract or vice versa."